**Q: Where did "Mark as unread" go in Claude Desktop? I used it on chats I wanted to come back to, and a colleague insists it's still in there somewhere.**

Your colleague is probably remembering an earlier version of the app. Claude Desktop v1.46388.1, released on 2026-09-04, removed the "Mark as unread" action for chats. The removal was listed among that release's general changes to the app, so its absence after you updated to v1.46388.1 was deliberate and not a fault in your installation.